**Q: Our UI has a Stop button that interrupts the agent. A user clicks it, the session goes idle, and my code shows "Finished." All workflow runs had already ended, so isn't that right? (Claude Managed Agents)**

No. An idle that your own request caused doesn't count toward completion. In the Managed Agents beta, work that uses workflow runs (background executions of programs the agent writes) is done when every run has its `workflow_run.status_ended` and an `end_turn` idle follows that you didn't trigger.

Once you've sent `user.interrupt`, disregard idles until you send your next `user.message` or `user.define_outcome`. Only a `session.status_idle` arriving after one of those two events is eligible. In practice, set a flag when you interrupt and clear it when you send either event.